**Q: A colleague told me Claude Managed Agents only exists on Anthropic's own API, not Bedrock. True?**

Your colleague is mistaken. Claude Managed Agents, Anthropic's feature for creating autonomous agents, is offered on four platforms:

- Claude API
- Amazon Bedrock
- Claude Platform on AWS
- Claude Models on Google Cloud (Anthropic managed)

The status is beta on every one of the four, including the Claude API itself. Note that Amazon Bedrock and Claude Platform on AWS are separate entries in that list, and both are supported. The Google Cloud offering that qualifies is the one named Claude Models on Google Cloud (Anthropic managed).